**Check for an existing stack before creating an MCP tunnel directory**

Replaced containers and possibly overwritten files are the cost of one easy mistake with Claude Enterprise MCP tunnels on Docker Compose. It happens when a host already has a tunnel stack running from a directory called `mcp-tunnel` and an engineer deploys a new stack from a directory with that name too. Before preparing the deployment directory, look at what the host runs. Where `mcp-tunnel` is taken, the new stack needs a different install name.